A gardening-advice app has a "forget this note" button that erases one outdated thing the agent remembers. The backend holds `DeleteMemoryStore`, but pressing the button produces an access denial.

On Claude Platform on AWS, routes inside a Claude Managed Agents memory store are governed by two AWS IAM actions. `GetMemoryStore` authorizes listing and reading under `/v1/memory_stores/{id}/memories` and `/v1/memory_stores/{id}/memory_versions`. `UpdateMemoryStore` authorizes the changes:

```text
POST   /v1/memory_stores/{id}/memories
POST   /v1/memory_stores/{id}/memories/{id}
DELETE /v1/memory_stores/{id}/memories/{id}
POST   /v1/memory_stores/{id}/memory_versions/{id}/redact
```

Erasing a single memory therefore calls for `aws-external-anthropic:UpdateMemoryStore`, which also covers creating and editing memories and redacting a version. `DeleteMemoryStore` applies to `DELETE /v1/memory_stores/{id}`, the whole store. To display the notes beside the button, the backend needs `GetMemoryStore` as well.